# Two links, made by two parties

Anthropic's Verification Portal handles two kinds of link for platforms that use user profiles, the Claude Platform records that separate one end customer's traffic from another's.

The first link belongs to the end customer. It connects a user profile to the customer's own Anthropic organization. The connection carries no approval. Its effect is that programs the organization is approved for reach the requests that include the profile's ID. Cyber Verification Program access levels fall outside this rule, since the customer has to turn them on for each linked profile.

The second link belongs to the platform, and it is required when user profile IDs are sent to Amazon Bedrock or to Claude Models on Google Cloud (Google managed). It connects an AWS account or Google Cloud project to the platform's Anthropic organization. Without it, Anthropic sees profile IDs that it can't match to the platform's user profiles, so a profile's programs have no effect on requests from that account or project.

Three rules govern the cloud link. Every account or project that sends requests with user profile IDs should be linked. The only organization to link it to is the one that creates the user profiles. The platform's own usage goes in a separate account or project, and that one needs no link.

The cloud link also calls for caution. A platform has no way to undo it on its own, and making it can end access that Anthropic granted the account or project earlier, such as a data retention exemption. When the account or project already has access of its own, the platform should consult its Anthropic account team first.